Recruiters at a staffing agency lose their interview-prep plugin for a minute or two whenever CI uploads a build. Each upload becomes the served version, and members lose access until its content scan passes.

Pinning fixes this. In the Plugins API for Claude Enterprise, choosing a version pins an organization-owned plugin to it. Send `POST /v1/organizations/plugins/{plugin_id}` with:

```json
{"served_version_id": "<the ID of the version you want served>"}
```

Send it even if that version is already served. If the plugin was pinned earlier, the request sets the pin through the API, however it was set before. From then on, each upload is stored without being served, so recruiters stay on one version while the new build is checked.

The step is permanent: a plugin cannot be unpinned. Every later build the agency wants served must be promoted by setting `served_version_id` to its ID.